A studio making a trivia game moved its Claude agents to a new workspace. One programmer updated the workspace ID in his saved login using Anthropic's `ant` CLI, but listings still show the old workspace's resources.

He changed the config of his profile (the saved login) and kept the old token. `ant profile set` does not rebind credentials that were already issued. An interactive-login token is bound to one organization and at most one workspace, and the Claude API shows only that workspace's resources. After changing a profile's target, he has to log in again under the same profile to mint a token for the new target:

```sh
ant profile set workspace_id wrkspc_01... --profile trivia
ant auth login --profile trivia
```

Once the second command finishes, `ant auth status` shows the active workspace, which lets him confirm the move.